An open-source maintainer is writing several slash commands and keeps redrafting the same prompts: which features, which environment, how urgent, how much code to scan.

The command-development skill in Anthropic's plugin-dev plugin lists four common templates for AskUserQuestion, the multiple-choice tool used in Claude Code commands:

- **Feature selection**, with the header "Features".
- **Environment configuration**: Development, Staging, Production.
- **Priority selection**: Critical, High, Medium, Low.
- **Scope selection**: Current file, Current directory, Entire project.

Only feature selection sets `multiSelect: true`, which lets the user pick several options:

```markdown
Question: "Which features do you need?"
Header: "Features"
multiSelect: true
Options:
  - Authentication
  - Authorization
  - Rate Limiting
  - Caching
```

This fits the skill's multi-select guideline: use it when a user might want any combination, and avoid it when only one answer can apply. The maintainer can adapt these templates and leave that line out of the other three.